**Recovering when an old container ID returns an error**

An application may store a sandbox ID from the Claude API code execution tool and send it in the `container` parameter more than 30 days after that sandbox was created. The request then fails with an error, and the old sandbox is not brought back. Dropping `container` and resending the request solves this by starting a fresh sandbox. The cause is container expiration, after which reuse is no longer possible.